The memory store extension is an optional addition suggested for the assistant-ui × Claude Managed Agents quickstart, a spreadsheet analyst chat app in anthropics/claude-quickstarts. It attaches a resource of type `memory_store` at the moment a session is created:

```
resources: [{ type: "memory_store", ... }]
```

With the store attached, the analyst remembers per-dataset conventions across chats. The exact shape comes from the `shared/managed-agents-*.md` docs of the `/claude-api` skill.